**Setting up `BetaRefusalFallbackMiddleware` in the Python SDK**

`BetaRefusalFallbackMiddleware` is imported from `anthropic` and passed in the client's `middleware` list to enable client-side fallback, meaning the SDK retries refused requests on another model. With the client below, a refused fast mode call to Claude Opus 5.5 moves to Claude Opus 4.8 at standard speed, and `response.model` identifies the model that served it.

```python
from anthropic import Anthropic, BetaRefusalFallbackMiddleware

client = Anthropic(
    middleware=[
        BetaRefusalFallbackMiddleware([{"model": "claude-opus-4-8", "speed": None}]),
    ],
)

response = client.beta.messages.create(
    model="claude-opus-5-5",
    max_tokens=1024,
    speed="fast",
    messages=[{"role": "user", "content": "Explain how SQL injection is prevented."}],
)
print(response.model)
```